The Zoom Meeting SDK for React Native wraps Zoom's native Meeting SDKs, and the numeric error codes that come from the native side must be interpreted using the platform's documentation. On iOS the native SDK is MobileRTC, so the iOS documentation applies; on Android it is ZoomSDK, so the Android documentation applies. This guidance appears in the React Native architecture notes of the partner-built Zoom plugin for Claude, in the anthropics/knowledge-work-plugins repository.